A backend engineer covering for a teammate on leave inherits a React screen that crashes in two different ways, and he rarely works on interfaces. The Debugging Guide for the coding agent in the archived `anthropics/riv2025-long-horizon-coding-agent-demo` repository gives a short checklist for each of the two messages.

For "Too many re-renders", the guide points to three places: `setState` called in render, the dependencies of `useEffect`, and unconditional state updates.

For "Invalid hook call", it gives three checks on where hooks are called. Ensure that hooks are at the top level, check for conditional hooks, and verify that they are inside a functional component.

The wording of the error tells him which list applies. The guide separately warns against making multiple changes at once, so he would change one thing, test it, and repeat.